Marisol runs operations for a small catering company. Every month she spends an evening feeding an AI chat one question at a time, pasting answers into a report, then asking the next question. She has heard that programmers hand whole jobs to Claude Code, but she has never opened a terminal.

Claude Cowork fits her situation. It brings Claude Code's agentic capabilities to knowledge work beyond coding and uses the same agentic architecture that powers Claude Code, with no terminal required. "Agentic" here means Claude takes on a complex, multi-step task and carries it out for her, rather than replying to prompts one by one. On a paid Claude plan, Marisol describes the outcome she wants, steps away, and comes back to finished work such as a formatted document, organized files or synthesized research.